A logistics dashboard tracks background jobs that audit shipping invoices. One job never appeared at all, and another died later with the unhelpful label `unknown_error`, though neither came near the published caps on agents, lifetime or open runs. These jobs are workflow runs in Claude Managed Agents (beta), executions of programs that the agent writes to run many agents.

The server has other limits on workflows beyond the listed ones, and the symptom depends on timing. If the workflow is over such a limit when the agent starts the run, the server refuses the start: the client gets a `workflow_run.error` and no run. If the run goes over one later, the client gets a `workflow_run.error`, and the run can then end with `unknown_error`. The dashboard should record `workflow_run.error` events, including those that come with no run.